**Q: I'm posting before-and-after latency numbers for a change to our Claude API integration. Is showing the two timings enough?**

Add the sample behind them. A before-and-after result should say how many tasks were timed and how many runs were made, so a reader can judge how much weight the numbers carry. If you ran the comparison only once, say so plainly and describe the result as indicative. One run is weak evidence because Claude API latency moves with traffic load and time of day, and you need repeats to see how large that noise is. Put the task count and the run count right next to the timings.